A coffee roaster runs a wholesale ordering assistant and a separate retail brew-guide bot, each in its own Anthropic workspace. One trust rule lets the pipeline into both. Writing the pipeline's settings file, the developer wonders what must go in it and how Terraform will know which workspace is meant.

That file is a federation profile for the Anthropic Terraform provider on the Claude API. It names the federation rule, the service account, the organization, and the file that holds the workload's identity token. When the rule covers several workspaces or all of them, as the roaster's does, the profile's `workspace_id` setting picks the one to use.

The profile is saved as `configs/<name>.json` in the configuration directory, and the job selects it by setting `ANTHROPIC_PROFILE` to `<name>`.